An operations engineer is surprised to find a message in the team's live chat tool after testing a Claude Code plugin. She had assumed a test run was cut off from the network, but a hook in the plugin posted the message.

In `claude plugin eval` (Claude Code v2.1.269 or later), there is no network sandbox outside shell commands. Network access depends on what makes the request:

* Shell commands she grants run under the sandbox's network rules.
* A `WebFetch(domain:…)` grant reaches that domain directly.
* The plugin's own hooks and real MCP servers can reach any host.

Her hook fell into the third group. Before a run she should check what the plugin's hooks contact, and consider whether to start real MCP servers at all. An eval suite can hold MCP mocks, files under `mocks/` that supply tool results.